# Audit Checklist: Identifiers to Search for in a Claude API Codebase

Some Claude Platform changes show up as literal strings in code. Searching a repository for the three below reveals integrations that need attention.

**Search for `/v1/organizations/tunnels`.**
This is the earlier Admin API path for managing MCP tunnels, a feature in research preview. On June 22, 2026, management moved to the Claude API. Update each caller in three respects:

```
Path:       /v1/tunnels
Header:     anthropic-beta: mcp-tunnels-2026-06-22
WIF scope:  workspace:manage_tunnels
```

A caller that still succeeds on the old path has not necessarily been migrated, because the previous surface remains available during a migration window.

**Search for `claude-opus-4-7` used with `speed: "fast"`.**
The pair requests fast mode on Claude Opus 4.7. Deprecation was announced on June 25, 2026, with removal on July 24, 2026, after which such requests return an error. This differs from Claude Opus 4.6, where the same setting falls back to standard speed. Migrate matches to fast mode for Claude Opus 4.8.

**Search for `code_execution_`.**
The code execution tool's version is set in its `type`. Code that uses programmatic tool calling needs `code_execution_20260120` at minimum, and the same version introduced REPL state persistence, meaning retained state in the interactive interpreter. Setting `type` to `code_execution_20260120` adopts it, without a beta header. Before changing a match, verify two things. The model must be Claude Opus 4.5 or newer, Claude Sonnet 4.5 or newer, Claude Fable 5, or Claude Mythos 5. The installed SDK should include support, which the C#, Go, Java, PHP, Python, Ruby and TypeScript SDKs gained on June 18, 2026.